A third-grade teacher wants students to divide the distance from 0 to 1 into fourths on their own, so a line with marks already printed would give the work away.

Anthropic's k12-lesson-differentiation skill covers this with the `number_line` block in `differentiation.json`, the baseline file for its teacher plan and tier worksheets. The block takes `min`, `max`, `ticks` and optional `marks`. For her task, `ticks` is set to 0:

```json
{"type": "number_line", "min": 0, "max": 1, "ticks": 0}
```

This draws a bare line with only the `min` and `max` end labels and no tick marks, so students partition it themselves. Leaving `ticks` out is different from setting it to zero. When the field is omitted, the line defaults to 10 evenly spaced segments, which would hand her class tenths instead of a blank line.